A developer at a real estate listings company writes a parser for raw records of Anthropic access. To be lenient, it skips the first byte of each record and accepts whatever JSON follows.

A verifier for the Access Transparency transparency log (beta, for eligible customers, on the Claude Compliance API) must be stricter. The records are leaf entries, readable in entry bundles at `GET /v1/compliance/transparency_log/tile/entries/{index}`, and the first byte of each entry is its schema version. A verifier reading them rejects:

- an unknown version byte; the defined versions are `0x01` and `0x02`
- a leaf whose `type` is neither `anthropic_access` nor `cmek_preserve`

The version byte matters because new fields, new event types, and rule changes ship under a new one, while existing leaves never re-hash. The parser should check that byte against the versions it implements, then check `type`, before accepting the entry.